A Zoom Video SDK for Linux session that should never time out from idleness needs a timeout of 0, says the Zoom plugin's video-sdk/linux skill (anthropics/knowledge-work-plugins). The timeout is expressed in minutes, and the join example in that skill picks 40 minutes rather than disabling it. The number is written onto the `ZoomVideoSDKSessionContext` before `joinSession` is called, in the field named `sessionIdleTimeoutMins`.

```cpp
session_context.sessionIdleTimeoutMins = 40; // 0 = never timeout
IZoomVideoSDKSession* session = video_sdk_obj->joinSession(session_context);
```